The async tools client in Claude Managed Agents (beta, header `managed-agents-2026-04-01`) is a program that drives one agent session and runs a custom tool on the agent's behalf. Its work comes in three moves. When an `agent.custom_tool_use` event announces a call, the client starts the tool in the background. While the tool is busy, the client sends a `user.message` with another request. Once the tool finishes, the client returns its output in a `user.custom_tool_result` event. The tool run and the extra request share a single session.